# Questions and answers: tuning an unreliable Claude computer use agent

These questions concern the computer use tool on the Claude API, where Claude reads the screenshots that your application returns and requests mouse and keyboard actions for it to perform.

**The page has two similar buttons, and the click goes to the wrong one. What should I change?**

Start with the prompt. When an entirely different element is clicked, the likely reasons are an ambiguous instruction or look-alike elements near the target. Replace "click Submit" with wording that gives appearance and location, such as "the blue Submit button in the bottom-right".

**Does the size of each instruction matter?**

For the wrong-element problem, yes. Breaking the interaction into smaller steps is the second remedy, alongside positional wording.

**Accuracy is bad on every screen and with every prompt. Where do I look?**

Check the resolution, because consistently poor accuracy usually means that it is too low. Use 1280x720 as a baseline.

**My application is slow to redraw after a click. How do I handle that?**

Add a short delay after the action so that the interface can update. This Python helper waits half a second by default, and `click_at` stands for your own click function:

```python
import time


def click_and_wait(x, y, wait_time=0.5):
    click_at(x, y)
    time.sleep(wait_time)
```

Pass a different `wait_time` for an application that takes longer to respond.

**How do I find out which action went wrong?**

Keep a log of every action with its type, its parameters and its result, and consult it when you troubleshoot.